The same pump has failed again, and a reliability engineer is tired of fixing it only to see it return. He also needs the lost hours to reach the production report, and he wonders which machines cost the plant most overall.

The breakdown-diagnosis skill in Claude for Manufacturing goes beyond ranking causes. It drafts the PM (preventive maintenance) interval change that would stop the failure recurring, and it emits a downtime record for the next production report. These are the last two steps of its quick-start sequence, and the skill's output is always a draft that the technician applies.

For his wider question, the skill has a batch mode that ranks bad actors across every asset, instead of diagnosing a single machine.